**Telling Claude Desktop on 3P where the AWS CLI is**

*Our `aws` binary is installed somewhere that isn't on PATH. Can Claude Desktop still find it?*

Yes, from version 1.13576.0. Claude Desktop on 3P has a managed-configuration key named `inferenceBedrockAwsCliPath`, labeled "AWS CLI path" in the app. It is a string that takes the absolute path to the `aws` executable. If the key is unset, the executable is found on PATH, so machines with `aws` on PATH can skip it.

Because the key is consent-required, a path delivered by a bootstrap server applies only after the user approves it, unless machine-scoped device management set that server's address. The `trustBootstrapDelivery` key overrides that default, and a path set in an MDM profile, the local configuration file or the Enterprise Admin Console needs no approval.